**Decision guide: which part of the Vertex AI course to open**

This guide matches common learning needs to four sections of "Claude with Google Cloud's Vertex AI", a Claude Academy course.

**If the need is to write better prompts,** open "Prompt engineering techniques". Its lessons cover being clear and direct, being specific, structuring prompts with XML tags and providing examples.

**If the need is to build a retrieval pipeline,** open "Retrieval Augmented Generation", abbreviated RAG. It has lessons on text chunking strategies and text embeddings, one lesson on the full RAG flow and another on implementing that flow. The later lessons turn to BM25 lexical search, a multi-index RAG pipeline, reranking results and contextual retrieval.

**If the need is one particular Claude capability,** check "Features of Claude". Extended thinking, image support and citations each have a lesson there. Prompt caching has three: "Prompt caching", "Rules of prompt caching" and "Prompt caching in action".

**If the need is to choose between a workflow and an agent,** open "Agents and workflows". Three lessons each treat a type of workflow: parallelization, chaining and routing. The remaining lessons address agents and tools, environment inspection and the direct comparison titled "Workflows vs agents".

Two placements are easy to guess wrong. Citations are taught under "Features of Claude", not under RAG. The lesson on agents and tools belongs to "Agents and workflows", not to the course's separate section on tool use.